# Worked example: from a 401 header to an authorized MCP request

This trace follows the authorization discovery flow of the Model Context Protocol specification, version 2026-07-28. The MCP endpoint is `https://example.com/public/mcp`, and its authorization server has the issuer URL `https://auth.example.com/tenant1`.

**The header points the way.** The MCP server's 401 response has a `WWW-Authenticate` header whose `resource_metadata` value is a URL. The client pulls that URL out and fetches it:

```http
GET https://example.com/.well-known/oauth-protected-resource/public/mcp
```

What comes back is the protected resource metadata, the MCP server's document that holds the authorization server URL.

**The client works locally.** Before any contact with the authorization server, it validates this resource server metadata and builds the URL for the authorization server's own metadata.

**Discovery moves to the authorization server.** The client tries OAuth 2.0 Authorization Server Metadata and OpenID Connect Discovery 1.0 endpoints in priority order. This issuer URL has a path component, `/tenant1`, so the order is:

```http
GET https://auth.example.com/.well-known/oauth-authorization-server/tenant1
GET https://auth.example.com/.well-known/openid-configuration/tenant1
GET https://auth.example.com/tenant1/.well-known/openid-configuration
```

The authorization server returns its metadata. The client must confirm that the document's `issuer` value is identical to `https://auth.example.com/tenant1`, the identifier used to construct the URL, and must not use the metadata if the two differ.

**The token is put to use.** After the OAuth 2.1 authorization flow yields an access token from the authorization server, the client sends its MCP request to `https://example.com/public/mcp` with that token attached. The MCP server returns an MCP response, and the two keep communicating with the valid token.